A $25 limit on a Claude Managed Agents session (beta) is written as `"2500"`, since budget amounts count cents. A limit like this belongs on any session whose agent can start workflow runs, that is, an agent with dynamic workflows enabled in its `multiagent_20261001` block. The value goes in `max_list_cost.amount`, next to a `currency`, inside an object of type `limit` passed as `budget`. With the Python SDK, where `orchestrator` is the coordinating agent:

```python
client.beta.sessions.create(
    agent=orchestrator.id,
    environment_id=env.id,
    async_tools={"type": "enabled"},
    budget={"type": "limit", "max_list_cost": {"amount": "2500", "currency": "USD"}},
)
```